**The Channels tab in Claude Tag admin settings**

The **Channels** tab in Claude Tag's admin settings lists the Slack channels that Claude was added to, and it fills in automatically. Each channel sits under its workspace. A row is labeled with the name an admin gave the channel's page, the channel's name in Slack, or the raw channel ID. Opening a row leads to the channel's page, where **Add > Bundle** under **Claude's access** attaches a bundle. A bundle added this way gives that channel access on top of the baseline it inherits from its workspace.